`enforcement_status[]` is a filter for listing Claude Platform user profiles, the records that tell Anthropic which end customer a request is for. Added October 21, 2026, it found profiles with an open restriction or ban, alongside the new `enforcement_status` and `enforcement_actions` profile fields. A second route had arrived a day earlier: organization webhooks in the Admin API, with events for a restriction or ban starting and ending. The webhooks were in beta with the `webhooks-2026-10-07` header, and access had to be requested from the Anthropic account team.